A monitoring system that uses PagerDuty's Events API needs a routing key, and that key is the `integration_key` of an integration on a service. Existing integrations cannot be listed with a GET of their own; the pagerduty-api skill in Anthropic's claude-tag-plugins repository reads them through the service:

```
GET /services/{id}?include[]=integrations
```

A new one is made by sending an `integration` object with a `name` and the type `events_api_v2_inbound_integration` to `POST /services/{id}/integrations`.